**Q: Is Claude basically just another chatbot? I already have one for quick questions and don't see why I'd need a second.**

Claude, Anthropic's AI assistant for life and work, is designed to be a thinking partner, so quick questions are only part of what it does. It handles a wide range of conversational and text processing tasks, including summarization, search, creative and collaborative writing, Q&A and coding. Claude can automate work, and it can also augment work that you are doing yourself. You might have it summarize a long document for you, then draft a report together with it. It is meant to help you tackle complex problems and work through challenging situations as well as answer simple questions.